**Q: Is there a way for messages from a chat app to get into my Claude Code session? And can I package that in a plugin?**

The feature you want is a channel, which lets an outside system, such as a chat app, send messages into a session. A plugin can provide one, and it takes two parts in `.claude-plugin/plugin.json`. The first is an MCP server, one of the plugin's own servers. The second is an entry in the `channels` manifest key that binds to that server. The entry can also prompt the user for its own configuration; a Telegram channel, for example, can bind to a `telegram` server and ask for a bot token.